`Plugin '<name>@<marketplace>' is already installed globally` is Claude Code's refusal when you run `/plugin install` for a plugin that is already installed at user scope or by managed settings. If you typed the name without `@<marketplace>`, the message omits `globally`. There is nothing to add, because the plugin is available in every project already. To change its scope, enable or disable it, or configure it, open `/plugin` and go to **Installed**.